**Scrolling back past several compactions, and fewer repeat approvals, in Claude Code**

Scrolling back through a Claude Code conversation that had been compacted several times once reached only the latest interval of history. Since version 2.1.224 everything from before the compactions stays in scrollback, an improvement made to fullscreen mode. That version also ended a repeated request: when an organization's settings have not changed, a re-login or an org switch doesn't bring back the approval prompt for managed settings.